**Tools, Prompts, and Resources tabs in MCP Inspector version 2**

The Tools, Prompts, and Resources tabs in version 2 of the MCP Inspector appear only once the inspector is connected to the server. The MCP Inspector is the browser-based testing tool in the Python SDK for the Model Context Protocol (MCP). Connecting is done with the switch on the server's card, and the three tabs show up after that.